Every failure in Omar's nightly report job produces the same log line, because he wrapped his agent call in one catch-all handler. He can't tell a missing installation from a crashed process.

The Claude Agent SDK for Python exports separate error classes from `claude_agent_sdk`. `ClaudeSDKError` is the base error. `CLINotFoundError` means Claude Code is not installed, and `CLIConnectionError` covers connection issues. `ProcessError` means the process failed, with the exit code in `e.exit_code`. `ResultError`, a subclass of `ProcessError`, means the run ended with an error result. `CLIJSONDecodeError` signals JSON parsing issues.

```python
from claude_agent_sdk import query, CLINotFoundError, ResultError, ProcessError

try:
    async for message in query(prompt="Hello"):
        pass
except CLINotFoundError:
    print("Please install Claude Code")
except ResultError as e:
    print(e.result or e.errors)
except ProcessError as e:
    print(f"Process failed with exit code: {e.exit_code}")
```

Omar can add clauses for `CLIConnectionError` and `CLIJSONDecodeError` in the same way.